**Revising a rendered worksheet and leaving the scripts unread**

A revision to a teacher plan or tier worksheet already rendered in Word is made by changing the content file, `differentiation.json`, and rendering again, with no hand edits to the output and no layout code. Questions about what the renderer does are answered by `rendering/docx.md`, which specifies its behavior fully, so Claude is directed not to inspect the files in `scripts/` by opening them or by running cat, head or grep. Both instructions are Word path rules in Anthropic's `k12-lesson-differentiation` skill.